# Briefing: Reclaim.ai in the Claude marketplace

**What it is.** Reclaim.ai has a listing in the Claude marketplace under the tagline "Advanced scheduling for personal and work calendars." The listing describes it as bringing intelligent time management directly into Claude, and it states three aims for the user's schedule: to plan it, to protect it and to optimize it. The page carries an "Add to Claude" link.

**Which calendars it works with.** Two calendar systems are named as supported, Microsoft Outlook and Google Calendar.

**What kind of work it handles.** According to the listing, Reclaim.ai supports complex workflows, and three are given as examples:

- finding time to meet with coworkers
- resolving conflicts on the user's calendar
- helping the user block out time to get work done

The first of these involves other people, the second deals with clashes on the user's own calendar, and the third reserves hours for the user's work.

**How changes reach the calendar.** The listing says that all calendar changes are drafted for the user to review holistically. A proposed change therefore starts as a draft, and the user can consider the drafts together. There is also an option to see the optimized schedule visually before applying it. That visual preview is presented as something the user may choose, while drafting is said to cover every calendar change.